The dependency lockfile of a brewery batch-notes assistant hasn't changed in a long time. Now Anil has to mark each Claude request with the brewery behind it, and the app talks to Claude on Amazon Bedrock (`bedrock-runtime`) through a pinned, older `AnthropicBedrock` SDK client.

The marking is done with a user profile ID, which attributes a request to an end customer. The latest `AnthropicBedrock` version accepts that ID and handles it like the `bedrock-mantle` client does. An earlier version leaves the request unattributed unless Anil adds the ID himself.

Upgrading isn't automatic, though. Anil should first check which models need an earlier SDK version. If his model is among them, he stays on the older client and adds the ID manually. It must end up in the request body as `user_profile_id`, because Bedrock doesn't read the `anthropic-user-profile-id` header.